**Q: What's the right way to give every session on our self-hosted runners the same MCP servers? I tried `claude mcp add` in the Dockerfile and nothing showed up.**

You likely left off `--scope user`. In a Claude Code self-hosted environment (public beta on Team and Enterprise plans), adding MCP (Model Context Protocol) servers at image build time with `claude mcp add` is the right approach, and it's the same command as on a desktop install. But the default local scope stores servers under a per-directory key, and the runner doesn't copy that key into sessions. User scope is required:

```dockerfile
RUN claude mcp add --scope user sidecar -- /usr/local/bin/mcp-sidecar
RUN claude mcp add --scope user --transport http internal http://mcp-gateway.svc.cluster.local:8080
```

The first line registers a local command, the second an HTTP server.